**Fifteen tools for SNOMED CT in Claude**

Fifteen tools make up the connector through which Claude reaches SNOMED International's terminology server. Seven start with `snomed_` and four start with `snowstorm_`, which accounts for eleven. The last four are `fhir_metadata`, `list_terminologies`, `server_capabilities` and `server_health`. This set of 15 is the full tool list shown on the Claude marketplace for SNOMED CT Terminology.